**Which advisor call matters most?**

*If the timing of just one consult has to be right, which one?*

The first. Anthropic's coding prompt for Claude Haiku 4.5 executors using the advisor tool (beta) says the advisor, the stronger model being consulted, adds most of its value on the first call, "before the approach crystallizes." The prompt therefore puts that call in a specific window. Orientation comes before it: finding files, fetching a source, seeing what's there. Substantive work comes after it: writing, committing to an interpretation, building on an assumption. For an ambiguous bug report, the executor would locate the relevant files, call the advisor, and only then settle on what the report means and start editing. This prompt targets predominantly coding or write-task workloads.